**Q: Surely writing up a family interview is a quick job once the visit is over, maybe an hour?**

Not according to Felicia Curcuru, co-founder and CEO of the child welfare technology company Binti. In Anthropic's case study on Binti's use of Claude, she said: "Social workers spend hours interviewing a family in person. Then they have to go back to the office and spend 6-8 hours writing their notes and assessment of the interview." She added that social workers got into the profession to work with children and families, "but they spend 50% or more of their time doing administrative work."